**My code blocked a bad path from Claude's memory tool. What do I send back?**

Should I just ignore the command, or include the full path on my server so the error is easier to debug?

**Answer:** Do neither. When your code refuses a command from the Claude API memory tool, send the error back to Claude in a `tool_result` with `is_error` set to true. In the message, name only the path Claude sent. If Claude asked to create `/memories/../config/settings.json`, quote that string and not the place on disk it would have reached. Memory paths are only labels that your code maps to a folder or database, and naming just the label keeps the real location of your files from ever appearing in the conversation.